Making Claude more customizable and more capable is the role that Anthropic assigns to three features in its account of Claude Cowork, the desktop product through which non-developers such as analysts and lawyers delegate work to Claude. In the foreword to "Deploying Claude across your organization," Anthropic identifies those three features as plugins, skills and commands.